**I thought `cost_usd` was something only the fancy report viewer could produce. We don't have it installed, so is cost tracking off the table for our Claude hill-climb?**

Cost tracking still works. In an eval hill-climb on a Claude-powered app, `cost_usd` has two possible origins. When the full report viewer is on disk, it derives the value. When it isn't, you compute `cost_usd` yourself from each result row's `model` × `usage`, meaning the model on that row and the usage recorded for it. The rows are the per-case results that each round writes to `vN/results.jsonl`.

Whichever route applies, `cost_usd` feeds the `$/run` and `spend` columns of the per-round status table. If you track a budget, cumulative spend also includes the billed `usage` of failed attempts in each variant's `errors.jsonl`.